**WG Lead and IG Facilitator roles in the MCP project**

WG Lead (working group lead) and IG Facilitator (interest group facilitator) are the roles that lead groups in the Model Context Protocol (MCP) project. Both require Member status, the contributor ladder role for established, active contributors. Neither requires Maintainer status. The work done as a WG Lead or IG Facilitator counts toward advancement to Maintainer, the role that stewards a named area and holds merge rights there.